**Marking a stopping point instead of naming what to store**

An instruction like "store the policy" is not how caching works in the Claude API. The developer places a marker on one block of the request, and the API saves all content from the very beginning through that block, the marked block included. If a support app sends instructions first and a returns policy second, marking the policy saves both. Any subsequent request that opens with identical content gets that part from the cache and skips fresh processing of it. Prompt caching calls this saved opening stretch the prefix.